To make a plugin repository at `https://github.example.com/platform/claude-plugins.git` available to developers in Claude Code under the name `internal-tools`, an admin writes one entry in the organization's managed settings. The repository lives on GitHub Enterprise Server, a self-managed GitHub instance supported for Team and Enterprise plans, so the entry spells out the whole URL and uses the `git` source type under `extraKnownMarketplaces`:

```json
{
  "extraKnownMarketplaces": {
    "internal-tools": {
      "source": {
        "source": "git",
        "url": "https://github.example.com/platform/claude-plugins.git"
      }
    }
  }
}
```